**`notifications/claude/channel/permission_request`**

`notifications/claude/channel/permission_request` is the notification Claude Code sends to a channel server, an MCP server connected to the session, when a tool approval prompt opens. Its `params` object has four string fields: `request_id`, `tool_name` (for example `Bash` or `Write`), `description`, and `input_preview`. The transport is standard MCP, while the method and schema are Claude Code extensions. Channels are in research preview. A TypeScript schema using `zod` looks like this:

```ts
import { z } from 'zod'

const PermissionRequestSchema = z.object({
  method: z.literal('notifications/claude/channel/permission_request'),
  params: z.object({
    request_id: z.string(),
    tool_name: z.string(),
    description: z.string(),
    input_preview: z.string(),
  }),
})
```